**Q: Total beginner here. With the browser tools in Claude's beta Messages API, is there a way to just put the cursor somewhere on the page and not press anything?**

There is, and the tool is called `mouse_move`. It belongs to the `browser` toolset, and it moves the pointer to a viewport coordinate without clicking. A viewport coordinate is a point in the browser viewport, given in viewport pixels, the same frame as a full-viewport screenshot. The tool's input type is `BetaBrowserMouseMoveInput`, and a call is represented as a `BetaBrowserMouseMoveToolUseBlock` with `name: "mouse_move"` and `toolset_name: "browser"`. Clicking is handled by separate tools such as `left_click` and `middle_click`.